**Q: I get nervous whenever Claude Code is about to run something like `rm -rf`. Has anyone built something that lets me see what the command would change before it runs?**

The `blast-radius` mod in the anthropics/claude-code-playground repository does this. A mod is a Claude Code plugin with a hooks module, and this one holds a risky shell command and shows what that command would change. It then presents two buttons, Proceed and Cancel. The listed examples of risky commands are `rm -rf`, `git reset --hard`, a force push and a migration. You can find it in `claude-code/mods/blast-radius/`. It needs Claude Code 2.1.287 or later, and it is a personal setup shared as-is, not a recommendation.